**Q: Most loggers I've used start at "info". Is that also where the Anthropic TypeScript SDK starts?**

No, it starts one step quieter. With no configuration, `@anthropic-ai/sdk` runs at `'warn'`, so you see warnings and errors and nothing else. There are five levels in total, and `'warn'` sits in the middle of them:

| Level | What it shows |
|---|---|
| `'off'` | No log messages |
| `'error'` | Errors only |
| `'warn'` (default) | Warnings and errors |
| `'info'` | Info messages, warnings and errors |
| `'debug'` | Debug messages, info, warnings and errors |

To get info messages, ask for them on the client:

```typescript
import Anthropic from "@anthropic-ai/sdk";

const client = new Anthropic({ logLevel: "info" });
```

The `ANTHROPIC_LOG` environment variable also sets the level. Deprecation warnings are the exception to this ladder, since they can appear at any level, `'off'` included.